An administrator changed how long chats are kept, yet new conversations on a group of older Windows laptops didn't follow the new schedule. Those machines had received Claude Desktop through the .exe installer.

A change in Claude Desktop v20.10192.0 (2026-12-29) explains it. For third-party (3P) deployments, that release added tasks, without a shell, where Claude Desktop was installed with the older Windows installer (.exe). New conversations on those computers became tasks. As a result, `taskSessionRetentionDays` deleted them, not `chatSessionRetentionDays`. To control when these conversations are removed, the administrator has to adjust `taskSessionRetentionDays`. Users on those laptops should also expect that their tasks come without a shell.